Museums commission audio-guide scripts from an agent that runs in one sandbox per museum. The developer wants the Anthropic Python SDK there to use the museum's credential and never try to renew it, since the company's servers handle renewal.

Under Linked billing (Claude Platform OAuth, a Beta Service), each museum has an OAuth access token that bills only that museum. The sandbox reads it through a configuration profile. Create a configuration directory and add `configs/customer.json` with the authentication type `user_oauth`:

```json
{
  "version": "1.0",
  "authentication": {
    "type": "user_oauth"
  }
}
```

That is the complete file. Adding a `client_id` changes the SDK's behavior: it then expects to find a refresh token in the file and refreshes the token itself. A sandbox must never hold the refresh token, so the profile omits `client_id` and the back end supplies each new access token.